Choosing a value for `model` when Claude should think and call tools? Haiku offers `claude-haiku-4-5-20251001` and `claude-haiku-5-5`. Sonnet offers `claude-sonnet-4-6`, `claude-sonnet-5`, `claude-sonnet-5-5` and `claude-sonnet-5-6`. Opus has seven: `claude-opus-4-5-20251101`, `claude-opus-4-6`, `claude-opus-4-7`, `claude-opus-4-8`, `claude-opus-5`, `claude-opus-5-5` and `claude-opus-5-6`. Mythos contributes `claude-mythos-preview`, `claude-mythos-5`, `claude-mythos-5-1` and `claude-mythos-5-2`, and Fable adds `claude-fable-5`, `claude-fable-5-1` and `claude-fable-5-2`. These twenty models are listed as supporting the Claude Messages API tool loop with thinking.